Before writing any code, the technical lead at a veterinary clinic chain wants a list of the things his scheduling bot must react to: being added, being removed, being messaged and having its buttons pressed. The chatbot setup example in the Zoom plugin's team-chat skill (`anthropics/knowledge-work-plugins`) gives him a starting list. Its webhook handler, the function that receives Zoom's event requests, covers five event types:

- `endpoint.url_validation` is Zoom's check of the bot's URL.
- `bot_installed` logs `payload.accountId`.
- `bot_notification` means a slash command or a direct message.
- `interactive_message_actions` means a button click.
- `app_deauthorized` means the bot was uninstalled, and it logs `payload.accountId`.

Any other event falls to the default branch. The handler does not treat it as an error. It logs the event name and still answers with HTTP 200:

```javascript
default:
  console.log('Unsupported event:', event);
  return res.status(200).json({ success: true });
```